Midway through redesigning a checkout page, Noah wants to try a second approach without abandoning the first. His workaround is to open another terminal and paste a summary of the conversation into a new Claude Code session.

The `/fork` command replaces that routine. Claude Code 2.1.212, released on July 17, 2026, changed `/fork` to copy the conversation into a new background session while the user keeps working. The copy gets its own row in `claude agents`, so Noah can continue with the first design and find the alternative there.

People who knew the older behavior should note the rename. Before 2.1.212, `/fork` launched a subagent inside the same session, and that in-session subagent became `/subtask`. Noah types `/fork` for a separate background copy and `/subtask` for the in-session subagent.